At 75% and at 90% of a monthly cap, Claude gives notice in Slack before Claude Tag usage runs out. Both thresholds are tracked for the organization's spend limit and, separately, for any channel with a per-channel limit of its own. A given threshold fires no more than once a month per limit, although raising the limit allows it to fire again as usage climbs toward the new amount. These notices are called heads-ups.